Norwegian Bank Investment Management (NBIM), manager of Norway's sovereign wealth fund, backed its Claude rollout with training and a peer network. According to Anthropic's financial services guide to building autonomous AI agents, all staff had to complete mandatory 30-minute training modules that were developed with Anthropic. NBIM also set up an AI ambassador network, made up of 20 volunteers who drove adoption across departments.